Midway through typing a careful request, Priya, a mobile developer, realizes she needs to ask Claude Code a quick question first. Her workaround is cutting the draft to the clipboard, which fails whenever she copies something else in between.

`Ctrl+S` is built for this. With text in the input, it stashes that text and clears the prompt. She asks her quick question, and then, with the prompt empty, presses `Ctrl+S` again.

The restore brings back more than the words: the stashed text, the cursor position, any pasted content, and the input mode all return. Because the mode is preserved, a stashed `!` shell command comes back in shell mode. The restore happens only on an empty prompt; with text present, the key stashes that text.